Three dates frame the problem of the old lead telecommunications cables in Lake Tahoe, as Anthropic's case study recounts it: the cables were laid in 1955, they fell out of use in the 1980s, and a lawsuit filed in 2021 added to an already complicated environmental and regulatory situation. Residents who discovered the decommissioned cables faced all of this at once, and it became the challenge taken on by the Tahoe Lead Removal Project.